The content-calendar skill in the Saypage plugin for Claude plans the user's Instagram week. According to the marketplace listing, the plan covers how many posts the user can really make and the format and subject of each one. It also sets the call to action, names the Saypage page or automation behind that call to action, and includes daily stories.